After an encouraging first month, a product director wonders how to turn enthusiasm into evidence. Anthropic's guide "Deploying Claude across your organization" describes Months 2-3 of a Claude Cowork rollout as the Pilot phase. Two or three champion teams, made up of early adopters, run real workflows and are measured against defined evaluation criteria. They check in weekly and demo their wins to adjacent teams. The goal is for champions to reach Levels 2-3, which means building their own skills (encoded workflows) and then scheduling them. The guide tells the director what to look for: measurable time savings, champions building and scheduling custom skills, and pull from other teams.